An engineer refactoring an inventory agent wonders whether message-writing deserves its own helper agent that drafts each alert from scratch. In StockPilot, the inventory-agent workshop in Anthropic's cwc-workshops repository, the notify-templates skill says no. Its opening line gives the reason: "Notifications are template fills, not creative writing."

A subagent is a separate agent that the main one hands work to, and the skill's instruction about it is in bold: "Do not spawn a subagent for this." The procedure it gives Claude has two steps. First, fill the template's slots, the double-brace placeholders such as `{{sku}}` and `{{on_hand}}`, from data Claude already has. Second, append the finished message to the outbox, the file `/mnt/user/sinks/outbox.jsonl`. The wording is already fixed by the templates for Slack alerts, supplier emails and escalations, so only the values change from message to message.